Where should the everyday instructions go, and where the rarely used ones? A developer teaching Claude to script a 3D-printer farm has a draft in which the main file points to a second file, which points to a third holding the substance.

In Agent Skills, directories of instructions that Claude enters through `SKILL.md`, this draft matches the layout that Anthropic labels bad: `SKILL.md` links `advanced.md`, which links `details.md`, where the actual information finally appears. Claude might read a file reached this way only partially.

Anthropic's good layout is one level deep. Basic usage stays inside `SKILL.md`, and each further topic gets a labeled link of its own:

```markdown
# SKILL.md

**Basic usage**: [instructions in SKILL.md]
**Advanced features**: See [advanced.md](advanced.md)
**API reference**: See [reference.md](reference.md)
**Examples**: See [examples.md](examples.md)
```

For the printer farm, queuing a job would be explained inline, and everything else would be one link away.